**Q: New to Claude Code. How do I actually switch fast mode on and off?**

Fast mode runs a supported model such as Opus 5.5 up to 2.5x faster at a higher per-token price. Type `/fast`, press Space to flip it on or off, and press Enter to confirm your choice. If you use the VS Code extension, the **Toggle fast mode** command does the same job.

These steps don't carry over unchanged to Google Cloud. On Agent Platform and on Claude Models on Google Cloud (Anthropic managed), `/fast` and the `fastMode` setting work differently, so use the instructions specific to that platform.